**I run paid search and social for a few brands. I assumed the `ads` part of Ads by Markifact audits just one platform at a time. Is that so?**

No. The `ads` component of the Ads by Markifact plugin for Claude is meant for reports and audits that cover either one ad platform or several. Its description gives Google Ads, Meta Ads, TikTok Ads, LinkedIn Ads and Microsoft Ads as examples of such platforms. An audit limited to Google Ads fits its purpose, and so does a report that spans Google Ads, Meta Ads and LinkedIn Ads together. More broadly, `ads` runs paid ads across platforms through Markifact, and reports and audits are among its uses, not the whole of them.